**Templates: the admin setting for Claude Data**

**Templates**, found in Organization settings > Artifacts (claude.ai/admin-settings/artifacts), is where Owners and Primary Owners on Team and Enterprise plans manage Claude Data for their organization. Claude Data is the feature that builds dashboards, data stories, short videos, and letters from company data. On Team plans it is on by default. On Enterprise plans it turns on by default on November 20, 2026, unless an owner has already saved a setting.